**Fixing `406 Not Acceptable` from a local MCP server**

A `406 Not Acceptable` reply is what the dice-rolling quickstart MCP server returns when a hand-sent request leaves out one required header. That server is written in JavaScript with the MCP TypeScript SDK, gives Claude a `roll_dice` tool, and receives requests over Streamable HTTP as POSTs to `http://localhost:3000/mcp`. Declaring the JSON body's content type is not enough by itself. A `curl` request needs both of these lines, and the second one, the `Accept` header, is the one whose absence triggers the 406:

```bash
-H 'Content-Type: application/json' \
-H 'Accept: application/json, text/event-stream'
```